**Choosing between Claude Sonnet 5.6 and Claude Opus 5.6 for an offline data-analysis batch. What's the price gap?**

Opus 5.6 costs exactly double per token. In the Message Batches API, Claude Sonnet 5.6 is billed at $1 / MTok input and $5 / MTok output, while Claude Opus 5.6 is billed at $2 / MTok input and $10 / MTok output (MTok stands for million tokens). A job with 10 million input tokens and 1 million output tokens therefore comes to $15 on Sonnet 5.6 and $30 on Opus 5.6.

The $1 / $5 rate also covers Claude Sonnet 5 and Claude Sonnet 5.5, and the $2 / $10 rate also covers Claude Opus 5.5. Claude Opus 5 is not in that group: its batch price is $2.50 / $12.50.